Emailing server operators one by one to ask for app credentials has eaten most of Hana's week. She builds a note-taking app that connects to Model Context Protocol (MCP) servers, and most operators have never heard of her.

OAuth Client ID Metadata Documents address this common MCP scenario, in which servers and clients have no pre-existing relationship. In MCP authorization (version 2026-07-28), the client's identifier can be an HTTPS URL, and that URL points to a JSON document containing the client's metadata.

Hana publishes a file at an address such as `https://app.example.com/oauth/client-metadata.json` with her app's `client_id`, `client_name` and `redirect_uris`. Her app then sends that URL as its `client_id`, and the authorization server fetches the document to learn about the app. Her app first checks that the authorization server advertises `client_id_metadata_document_supported` in its OAuth metadata, since other servers need a different registration method.